**New Claude Code worktree, no `.env`. App won't start. Fix?**

That is expected, because a worktree is a fresh checkout and gitignored files aren't in it. Create a `.worktreeinclude` file at the repo root and list the gitignored files you need, using the same syntax as `.gitignore`:

```text
.env
.env.local
config/dev-credentials.json
```

Claude Code copies the listed files into every worktree it creates.

Stick to small files in that list. Adding `node_modules` would mean a full copy for each worktree. Dependencies are better handled by keeping the install command in `CLAUDE.md`, so Claude can run it in the new checkout.